After ten minutes of clicking through admin screens, Darius still can't find where to upload his newsroom's checklist for pull requests. He assumes that the automated reviewer on their GitHub repository needs a path registered somewhere before it will read the list.

Nothing needs registering. Code Review for Claude Code takes review-specific rules from a file named `REVIEW.md` at the repository root. It auto-discovers the file there, and no configuration is needed. Darius creates `REVIEW.md` in the top-level folder of the repository, writes the checklist into it and commits it. The rules add to the default correctness checks, which target bugs that would break production.

Code Review, which posts its findings as inline comments on GitHub pull requests, is available on Team and Enterprise plans. Organizations with zero data retention enabled can't use it.